Putting International Financial Reporting Standards (IFRS) first, handling several currencies and supporting several users are three traits that one Claude marketplace listing claims together for its accounting plugin. The listing presents the plugin as working this way by default, for an audience of accountants, finance teams and the businesses they serve. The plugin described as IFRS-first, multi-currency and multi-user is Jaz Accounting.